**I've just started as a buyer and we use the Claude for Manufacturing plugin. If I tell the supplier-quote-request skill "send them out", it emails the suppliers for me, right?**

It doesn't. The skill leaves every supplier email for the buyer to send, so "send them out" gets you the drafts and a sentence saying nothing was sent. Saying yes has a limited scope as well: it covers the drafts you were shown, going to the suppliers you were shown. After you have sent an email yourself, tell the skill, because it records a send only when the buyer says they sent it and gives the date. The first send recorded this way is stored as `rfq_issued_at`.